A dashboard at a travel-agency platform showed fewer flagged agencies than expected. The platform gives each agency a Claude Platform user profile, a record for one end customer, and lists the profiles that Anthropic has restricted or banned. The developer traced the gap to her paging loop, which stopped as soon as a response came back with fewer items than she had asked for.

That stopping rule doesn't work for the user profiles list. A response can contain fewer profiles than `limit`, or none at all, while more of the list remains. A short page or an empty page is therefore not a sign that the list has ended. The reliable signal is the `next_page` field. Her loop should request another page whenever `next_page` has a value and finish only when `next_page` is `null`.